# FAQ: restrictions and bans on Claude Platform user profiles

On Claude Platform, you create a user profile for each end customer, and inference requests can carry that profile's ID.

**Who places a restriction or ban, and who feels it?**
Anthropic places it. Restrictions and bans are both called enforcement actions. As long as one is open, Anthropic can refuse some or all of the inference requests that carry the affected profile's ID. Requests from the rest of your end customers carry on unaffected.

**Is a restriction just a milder word for a ban?**
No. A restriction limits how Anthropic serves the end customer until it ends, and some of their requests might still go through. With a ban, Anthropic has stopped serving the end customer where the ban applies and doesn't plan to resume there. A ban has no end date, and the end customer has no way to clear it.

**Which field tells me the overall state?**
Read `enforcement_status` on the profile. It is `banned` when a ban is open, `restricted` when one or more actions are open and none is a ban, and `unrestricted` when the profile shows no open action.

**Must I cut off a customer who is restricted?**
Not when the restriction has an end date. In that case you don't need to stop serving them, and the restriction might cover only some models.

**Does `unrestricted` guarantee that requests are served?**
It doesn't. Anthropic can still refuse a request carrying the profile's ID for a reason that the profile's enforcement fields don't show. If you raise the refusal with Anthropic, provide the request ID of the refused request together with the user profile's ID.